An accounting firm's automation specialist, Hannah, is winding down a spreadsheet agent built on Claude Managed Agents. For her handover notes she wants to list which of its skills came from Anthropic and which were custom, without working from memory.

The reply of the beta Archive Agent endpoint of the Claude API, `POST /v1/agents/{agent_id}/archive`, is the agent object, and its example includes a `skills` array. Every entry there has `skill_id`, `type` and `version`. The `type` value separates the two kinds: `anthropic` for an Anthropic skill such as `xlsx`, and `custom` for a custom skill, whose example ID begins with `skill_`.

```json
{
  "skills": [
    {"skill_id": "xlsx", "type": "anthropic", "version": "1"},
    {"skill_id": "skill_011CZkZFNu9hAbo3jZPRgTmx", "type": "custom", "version": "2"}
  ]
}
```

Hannah groups the entries by `type`. Each skill's `version` is a string in this example.